**I keep hearing that Charm Industrial pulls CO₂ straight out of the air with machines. Is that how it works?**

No, plants do the capturing. Charm Industrial starts from agricultural and forestry residues, such as corn stover and wildfire mitigation thinnings, which hold carbon that the plants took from the air. Specialized fast pyrolysis machines then convert this biomass into a stable, carbon-rich bio-oil. The bio-oil is stored permanently in underground wells, which are overseen by the Environmental Protection Agency. So machines are involved, but their job is to turn plant residue into a form of carbon that can be kept underground. Anthropic's case study on Charm Industrial's use of Claude describes this process.